A contractor has inherited a ticketing site whose code imports `braintree-web`. The client wants a quicker way to pay for buyers who have no account, and the contractor isn't sure whether questions about this belong with PayPal tooling at all.

They are among the topics of `paypal-routing`, a skill included in the PayPal plugin for Claude on the claude.com plugin marketplace. The skill's job is to route PayPal developer questions. Its listing names PayPal payments, subscriptions, checkout, invoices, disputes, webhooks, BNPL (buy now, pay later), Venmo, SDK v5 and v6, Fastlane, Braintree Fastlane, braintree-web and accelerated guest checkout. The contractor's library and the client's request, accelerated guest checkout, both appear on that list. The skill is part of the plugin and sits beside a second skill, `paypal-best-practices`, which supplies integration guidance and code examples. The listing's "Add to Claude" link adds the plugin.